An engineer at a call-center software vendor plans to downgrade a retail client and assumes that the client's own storage bucket will follow the requests to their new destination. On Claude Platform, it won't.

When a customer leaves Enterprise Frontier Safeguards (EFS), their requests go through the workspace without EFS. That workspace doesn't use a customer's own bucket or key. It applies its own settings for storage, retention, and Anthropic Human Review, whatever the client had arranged before.

The bucket doesn't come loose either. For a customer with a customer-held bucket, the bucket and any key stay attached to that customer's linked workspace, meaning the workspace linked to their user profile. The engineer should therefore read the settings of the workspace without EFS to learn how the retailer's requests will be handled after the move.